**What a LangChain XML agent for Claude needs, and where the prompt comes from**

Three ingredients go into the XML agent (a LangChain agent that calls tools through XML tags) built in the Claude Cookbook tutorial of March 14, 2024, which uses Python and langchain 0.1.11: a prompt, an LLM and a list of tools. Writing the prompt by hand is unnecessary, since LangChain hub hosts a ready-made one for conversational XML agents. It is named `hwchase17/xml-agent-convo` and is fetched like this:

```python
from langchain import hub

prompt = hub.pull("hwchase17/xml-agent-convo")
```